Three dots at the end of an integration's row open the **More actions** menu, where selecting **Revoke** and confirming permanently ends an iOS or macOS app's App Attest integration for the Claude API. Because the list spans all of the organization's workspaces, the **Workspace** column helps identify the right row, and the **Workspace** filter can restrict the view to a single workspace. These controls are at `platform.claude.com/keys/app-integrations`, the Claude Console's App integrations page.